**Where the AWS region goes when editing an agent**

The AWS region is written into the host name when an agent is modified through Claude Platform on AWS. The host begins with `aws-external-anthropic`, continues with the region, and ends in `api.aws`, after which the agent's path follows:

```
https://aws-external-anthropic.$AWS_REGION.api.aws/v1/agents/$AGENT_ID
```

A different region value therefore produces a different host. This address is the AWS form of Update Agent, the Managed Agents endpoint in beta that changes an agent's settings.